Oleksandr, a DevOps engineer, has three tickets about Model Context Protocol (MCP) access on his board. A monitoring daemon must query an MCP server, the build pipeline must call MCP tools during deployments, and a billing backend must integrate with a partner team's MCP server. He assumed each would need a different authorization design.

One recommendation covers all three: the OAuth Client Credentials extension. It is the recommended MCP authorization choice for a background service or daemon accessing an MCP server, for a CI/CD pipeline calling MCP tools, and for a server-to-server API integration. These cases share the absence of a human, and the extension authenticates machine to machine through the OAuth 2.0 client credentials flow without user interaction. For each ticket, Oleksandr must confirm that the MCP client explicitly supports the extension, which is never active by default.